The help desk for a library's study-room reservation app keeps asking users how they got into their Claude account, and few remember. The developer would like to log that detail automatically at login.

Signing in with Claude, currently a Beta Service, includes an `amr` claim in the ID token, the signed JWT identifying the person. It describes how the person signed in to Claude and is an array holding a single value:

| Value | Method |
| --- | --- |
| `otp` | Emailed sign-in link, sign-in code, or organization invite link |
| `fed` | Google, Apple, Microsoft, or single sign-on |

For any other case the claim is absent, so the logging code has to handle a missing value. `fed` covers all four of its methods with one value. The app should record `amr` at sign-in, because an ID token from a refresh doesn't include it.